# Code review questions for Zoom Video SDK subscriptions on Windows

Subscribing means attaching a stream to an app's window or delegate. The questions below test subscription code against the rules in the singleton hierarchy guide, part of the Zoom plugin in Anthropic's knowledge-work-plugins repository.

**Why does `subscribeWithView` fail with error 2 when someone enters the session?**
The call is probably in `onUserJoin`, where the newcomer's video may not be ready yet. The guide shows this as the wrong pattern:

```cpp
void onUserJoin(..., userList) {
    user->GetVideoCanvas()->subscribeWithView(hwnd, ...);  // Error 2!
}
```

The subscription should move to `onUserVideoStatusChanged`.

**Can two participants be drawn with the same window handle?**
The rule is one HWND per video stream. The local user gets a window, every remote user gets another, and each handle goes into that user's own `GetVideoCanvas()->subscribeWithView(...)` call.

**Why does a remote screen share not work through the user's share canvas?**
`user->GetShareCanvas()->subscribeWithView(...)` does not work for a remote share, because share subscription differs from video subscription. The app has to use the `IZoomVideoSDKShareAction` delivered to `onUserShareStatusChanged`.

**What does that share callback receive, and what should it do first?**
Its parameters are `IZoomVideoSDKShareHelper* pShareHelper`, `IZoomVideoSDKUser* pUser` and `IZoomVideoSDKShareAction* pShareAction`. The plugin's example opens with a null check on the last one and then reads the share's state:

```cpp
if (!pShareAction) return;
ZoomVideoSDKShareStatus status = pShareAction->getShareStatus();
```